# How to work on several Claude Code plugins from one folder

These steps rely on Claude Code 2.1.265 (September 8, 2026), with the last one available from 2.1.261 (September 4, 2026).

**1. Put each plugin in its own child folder.** Version 2.1.265 allowed `--plugin-dir` to point at a folder of plugins. Every child folder that contains a manifest loads.

```
claude --plugin-dir ./my-plugins
```

**2. Add or remove plugins while the session runs.** The same release had Claude Code pick up child folders that appear or disappear under the parent folder during a session.

**3. Call a plugin's skill by its bare name.** Slash command matching improved in 2.1.265, and a skill that ships in a plugin became findable by its bare name. A slash command typed in the middle of a prompt began showing its matches as a list where there had been one suggestion. Outside fullscreen mode, Tab opens that list.

**4. Check how an installed plugin is displayed.** On the Installed tab and in `claude plugin details`, 2.1.265 made the marketplace entry the preferred origin of display metadata, with `plugin.json` filling whatever the entry leaves out. When the displayed details differ from what `plugin.json` says, compare them with the marketplace entry.

**5. Prune skills you do not use.** Loaded skills take up context. The `/skill-doctor` command, introduced in 2.1.261, shows which loaded skills go unused and what each costs in context, which tells you what to remove.